The HIPAA configuration is a Claude Enterprise organization setting that brings Claude Code (local mode) and Claude Cowork (local mode) under Anthropic's Business Associate Agreement (BAA). Local mode means a session running on a member's own computer: Claude Code in the terminal, Claude Code in the Code tab of Claude Desktop, or Cowork in Claude Desktop. The Primary Owner must apply the configuration to both products. This is required in addition to activating HIPAA compliance under "Data and privacy" in organization settings and accepting the BAA.